**Three terms inside `ccr_agent` event names**

"Agent", in the name of a Claude Tag Activity Feed event such as `ccr_agent_updated`, means a Slack channel or a Slack workspace. "Proxy profile", as in `ccr_agent_proxy_profile_bound`, means a Claude Tag Bundle. "Proxy rule", as in `ccr_agent_proxy_rule_created`, has two meanings: a domain entry, or the hosts and paths that get a Bundle credential. Changes from claude.ai and from the Claude Tag API (beta, Claude Enterprise only) share this vocabulary.